**Getting the hosted research agent to remember earlier turns**

A follow-up such as "Tell me more about the second one." only makes sense if the agent recalls the previous exchange. In the "Hosting your agent" cookbook, the request body holds just the new prompt; memory comes from the server resuming the Python Claude Agent SDK session, passing the SDK's stored ID to `resume=`. The caller's part is to keep the session ID in the URL unchanged, for instance `demo-1` in `POST /sessions/demo-1/messages`.

```bash
curl -N -s -X POST http://localhost:8000/sessions/demo-1/messages \
-H 'Content-Type: application/json' \
-d '{"prompt":"Summarize what we have discussed so far."}'
```